**Q: Custom tool in the Python Agent SDK. How do I describe each individual parameter, not just the tool?**

Use `typing.Annotated` from Python's standard library. Version 0.1.52 of the Claude Agent SDK for Python made both the `@tool` decorator and `create_sdk_mcp_server` support `typing.Annotated` for per-parameter descriptions. The descriptions end up in the JSON Schema that describes the tool's parameters, so each parameter can carry its own explanation.

This is distinct from MCP tool annotations. Those arrived in version 0.1.31 through the `@tool` decorator's `annotations` parameter and hold metadata hints such as `readOnlyHint` and `destructiveHint`. For text describing a single parameter, `typing.Annotated` on version 0.1.52 or later is the feature you want.